A meditation app's release agent needs a product manager's go-ahead before it publishes a new build. Watching the session, the developer sees screenshots still being generated and a changelog being drafted while the go-ahead is pending, and he files it as a bug.

This is how async tools work in Claude Managed Agents (beta, header `managed-agents-2026-04-01`), where the agent calls its tools from scripts. While the publish call awaits confirmation, it doesn't start, and only the code that needs its result has to wait, such as a step that reads the result to announce the release. The same script's other calls, the agent's other scripts and the agent itself can all continue. They aren't guaranteed to run at once, since the server can delay a call.

Any other risky step in the release therefore needs its own protection, either `always_ask` on the tool that performs it or an approval check in his code.